**`add_context(text_chunk, source_text)`**

`add_context` is a Python example function for contextual retrieval from Claude Academy's course on Claude with Google Cloud's Vertex AI. It builds a prompt asking Claude to situate a chunk within its document and sends that prompt as a single user message. It returns the generated context, a newline, and then the original chunk. `add_user_message`, `chat` and `text_from_message` are the course's own helper functions.

```python
def add_context(text_chunk, source_text):
    prompt = f"""
Write a short and succinct snippet of text to situate this chunk within the
overall source document for the purposes of improving search retrieval of the chunk.

Here is the original source document:
<document>
{source_text}
</document>

Here is the chunk we want to situate within the whole document:
<chunk>
{text_chunk}
</chunk>

Answer only with the succinct context and nothing else.
"""

    messages = []
    add_user_message(messages, prompt)
    result = chat(messages)

    return text_from_message(result) + "\n" + text_chunk
```